**How much work am I signing up for if I host the sandbox for Claude's tool-calling scripts myself?**

A good deal. Self-managed sandboxed execution of programmatic tool calling is complex to build and to maintain, and you take on two jobs: the infrastructure itself and the inter-process communication. In return, you get safe programmatic tool calling on your own infrastructure with full control over the execution environment.

That trade makes sense when security is critical and Anthropic's managed solution doesn't meet your requirements. If you're on a supported platform and model and don't need your own environment, Anthropic-managed execution has no infrastructure to run. It requires the code execution tool at `code_execution_20260120` or later.